A crossword-construction tool is about to be offered to publishers on whichever cloud they already use, and its developer wants one rule for switching on Claude's preview features everywhere.

Beta names are identical on every platform that accepts them, so one list of names serves. Two things vary: not every platform accepts every beta, and the way of sending differs. The Claude API, Claude Platform on AWS, Microsoft Foundry, Google Cloud and Claude in Amazon Bedrock (`bedrock-mantle` endpoints) all take the `anthropic-beta` header. Several betas go into a single header, separated by commas:

```
anthropic-beta: thinking-binding-controls-2026-08-01,mid-conversation-tool-changes-2026-07-01
```

Repeating the header once per beta fails on Google Cloud, which reads only one `anthropic-beta` header and ignores the others. The exception to the header rule is Amazon Bedrock's InvokeModel API, which reads beta names from the `anthropic_beta` array in the request body.